`cast_to=httpx.Response`, passed to the low-level `client.get`, `client.post` and similar methods of the `anthropic` Python SDK, is affected by the 1.x move from `httpx` to its fork `httpx2`. The response type involved is now `httpx2.Response`, not the class from the old `httpx` package. Its attributes are identical to the old ones, so the name of the type is what changes.

```python
# 0.x argument: cast_to=httpx.Response
# 1.x argument: cast_to=httpx2.Response
```